**Our staff chat in claude.ai all day, so if ops builds one MCP tunnel in the Claude Console, that covers them and our backend apps together, correct?**

It covers only the developer side. On Claude Platform, an MCP tunnel (research preview) links a workspace to your private Model Context Protocol servers, and those servers become reachable from two places: Claude Managed Agents and the Messages API. Tunnels created through the Console are not offered as connectors in claude.ai, which needs a separate MCP tunnel set up in Claude Enterprise.

Even for those two developer surfaces, the tunnel has to be active first. Active means that it has an active CA certificate and that the tunnel stack (cloudflared plus the proxy, running inside your network) is connected.